**`final_summary_prompt` in meta-summarization**

`final_summary_prompt` is the prompt that merges chunk summaries in the Python meta-summarization example of the Claude Cookbook guide "Summarization with Claude" (August 7, 2024). It inserts all of them with `"".join(chunk_summaries)` and describes them to Claude as chunked summaries of related documents from truthful sources. The call to `claude-sonnet-5-5` uses the system prompt "You are a legal expert that summarizes notes on one document." The prompt opens like this:

```python
final_summary_prompt = f"""
You are looking at the chunked summaries of multiple documents that are all related. Combine the following summaries of the document from different truthful sources into a coherent overall summary:
{"".join(chunk_summaries)}
"""
```